# Decision guide: compact through the tool runner or from your own loop

On-demand compaction, in beta on the Claude API under `compact-2026-09-04`, turns a conversation into a summary block when your application asks. You can send the request yourself or let the SDK tool runner do it.

**Timing belongs to you either way.** Compaction can follow any completed turn. Estimate the next request by summing `input_tokens` and `output_tokens` from the last `usage` (plus the cache token fields under prompt caching), or use the token counting endpoint. Compare the result with a limit of your choosing below the context window.

**Does your conversation already run on the tool runner?** Then call `compact_before_next_turn()` in Python, `compact_before_next_turn` in Ruby, `compactBeforeNextTurn()` in TypeScript, Java or PHP, or `CompactBeforeNextTurn()` in C# or Go. After the current turn and its tool calls complete, the runner requests the summary and replaces its history. Supply the beta at creation; the runner won't. In your own loop, you must send pending tool results before compacting, because a final `assistant` turn with an unanswered tool call gets a 400.

**Do you use `context_management`?** It can't share a request with `compaction`. The runner leaves it off the compaction call, but a compaction edit in that field prevents the runner from compacting. Pick one kind of compaction per runner.

**Do you set output controls?** `stop_sequences`, `output_config.format`, and `tool_choice` of type `any` or `tool` are rejected on compaction requests. A hand-written loop must omit them. The runner omits them and resends them afterward; a 400 caused by one means you should upgrade to the latest SDK version.

**Do you use a task budget?** The runner forwards it as is, so `output_config.task_budget.remaining` has to stay unset to avoid a 400.